**We have a Claude Console organization for our API work. Can we use the Connectors API to deny connector requests there, or is it tied to a certain plan?**

A Claude Console organization can't use it. The Connectors API is in beta and is available to Claude Enterprise organizations only. Two kinds of organization are excluded: Claude Platform (Claude Console) organizations, and organizations with HIPAA readiness enabled.

These limits cover the Deny Connector Request endpoint, `POST /v1/organizations/connector_requests/{directory_connector_id}/deny`, which denies all members waiting on one connector from the connector directory. In an eligible Claude Enterprise organization, you call it with an Admin API key that has the `write:connector_requests` scope, and you include `anthropic-beta: ce-connectors-2026-09-16` on every request.